Dario builds a scheduling app for a wedding planning agency. Clients only need a "Join call" button, and he does not want to add tens of megabytes to the app for that.

One alternative in the Zoom plugin's SDK Size Optimization guide, from Anthropic's `knowledge-work-plugins` GitHub repository, is a deep link: a URL that opens the meeting in the native Zoom app instead of embedding the Zoom SDK. The URL is `zoomus://zoom.us/join?confno=` followed by the meeting number.

```swift
// iOS
if let url = URL(string: "zoomus://zoom.us/join?confno=\(meetingNumber)") {
    UIApplication.shared.open(url)
}
```

```kotlin
// Android
val intent = Intent(Intent.ACTION_VIEW, 
    Uri.parse("zoomus://zoom.us/join?confno=$meetingNumber"))
startActivity(intent)
```

The approach has zero SDK size impact. In exchange, each client must have the Zoom app installed, and the user experience is less integrated than an embedded meeting.